**Q: I think the Variations & Personalization for Etsy plugin can look over a listing I already set up and catch errors in the options. Is that so?**

It can, through the `check-options` skill. This part of the Variations & Personalization for Etsy plugin examines two things on an Etsy listing: the variations (choices such as size or colour) and the personalization (fields such as a text box that the buyer completes). The mistakes it looks for include sold-out options, odd prices, confusing names and unclear instructions. A seller asking to review their options is one situation in which the skill is used.